Self-hosted Claude Managed Agents, the option in which you run both the service and the sandboxes, fits two needs. The first is storage: agents, sessions and session history must be stored by you, on your infrastructure. The second is choice of inference provider: model calls must go to Amazon Bedrock, Claude Models on Google Cloud (Google managed), Microsoft Foundry, or your own model gateway. Either need alone is a reason to choose it.